Consider a PDF uploaded to Claude Platform with a one-hour lifetime and a batch of questions that runs for two hours. Messages API requests sent after the first hour still carry the same `file_id`, but they fail, because the file they point to has passed its expiry. This is how the Files API treats expired files: any message referencing one fails. The upload result's `expires_at` value shows when that cutoff arrives.